**No OIDC library here.** *Terse version: bare backend, Sign in with Claude, need to validate the ID token signature. Where do the keys come from, and do I write the crypto?*

Verifying by hand is the approach for your case, where no library selects the signing key. Begin by fetching the keys from the `jwks_uri` listed in the discovery document. Confirm that the header's `alg` equals your app's **ID token signing algorithm** in the Claude Console (accept ES256 and RS256 during a switch). Select the key matching both `kid` and `alg`, refetch if none matches, and reject the token if that fails too. For the last step, verify the signature with that key using a cryptography library for your language, then check the claims. The feature is in beta.